**Fewer status checks or faster results in Claude Code**

A server author running jobs as Model Context Protocol (MCP) tasks weighs two things: server load from Claude Code's polling, and how quickly Claude sees a finished result. One minute is the dividing line. Jobs that run past it suit a gap of 10000 to 30000 milliseconds, which leaves the server with fewer checks to answer. Quicker jobs suit a gap of 2000 milliseconds, which gets the outcome to Claude earlier. The server states its chosen gap in the task's `pollIntervalMs` field, here for a short job:

```json
{ "pollIntervalMs": 2000 }
```